Telling an official record apart from content that a data service produced on its own depends on how results are marked. One Claude marketplace listing says that self-generated content carries a label and is never passed off as an official record, and that each response names where it came from and under what licence. These are the claims of Twinkle Hub.